The meeting UUID is the identifier that the partner-built Zoom plugin for Claude recommends for tracking meetings. Its guide "Meeting Details with Event Subscription", which combines REST API lookups with webhook events, lists "Use meeting UUID for tracking" among its best practices. The stated reason is that the UUID is more reliable than the meeting ID for recurring meetings.